# Why agentic search scores depend on the harness

An agentic search benchmark gives a model a question that takes several rounds of searching, reading and cross-referencing to answer. The program around the model, which declares the tools, sets request parameters and runs the loop of calling the model, handling tool use and calling again, is the harness.

A Claude Cookbook notebook published on June 25, 2026 reported that Claude's published scores on two such benchmarks, DeepSearchQA and BrowseComp, can be reproduced on the public Messages API. Its Python harness rests on three features: programmatic tool calling, server-side compaction and task budgets. It also carries over to BrowseComp or to a custom deep-research benchmark once the dataset, a few config lines and the grader are replaced.

When a third party measures a lower score than the published one, harness configuration is a common cause. A handful of Messages API parameters make no difference in a short conversation, yet they become critical when an agent makes 30+ tool calls across hundreds of thousands of tokens.

Programmatic tool calling (PTC) gives the largest efficiency gain. In direct tool use, the model calls `web_search` or `web_fetch` and each result makes a round trip through the API. Under PTC, the model (`claude-sonnet-5-5` in the notebook) writes Python inside a `code_execution` sandbox, and that code invokes search and fetch. What the code prints as a summary is the only part that comes back to the conversation.

The scale of deep research explains the gain. One question can trigger 50+ fetches. Without PTC, the body of every one of those pages enters the context. With PTC, the pages are read inside the sandbox and the model surfaces just what it needs.